A product lead at an event-planning company lists four requirements for an AI assistant. It must reach the company's booking service, read venue and guest data from several places, make changes for the planner who asks, and leave that planner in charge. She wonders whether this takes four separate projects.

The Model Context Protocol (MCP), an open standard created by Anthropic, addresses all four. It gives AI assistants like Claude a standardized way to:

* Connect to external tools and services
* Access data from various sources
* Perform actions on behalf of users
* Maintain security and user control

Her team builds an MCP server that exposes the booking service's tools, resources, and prompts. Planners who add that server to Claude see it as a connector, authenticate it individually, and can disconnect at any time.